**Q: All my async tool calls have finished, yet setting `compaction` on my Claude Messages API request returns a 400. Is compaction just impossible in these conversations?**

One kind is unavailable and the other works. Compaction on demand, which uses the `compaction` parameter, isn't available with async tools. If `messages` contains a running result or a late result (results sent while an async call is in progress or after the conversation has moved on), a request that sets `compaction` returns a 400 error. Waiting doesn't help, because the error occurs even after every call has ended.

Compaction at a token threshold is supported. It uses the `compact_20260112` edit, which isn't the `compaction` parameter. If you switch to it, keep the messages before a `compaction` block when a call was still running at that block.